**When a Claude Code subagent's tool list resolves to nothing**

Suppose a subagent definition lists tools, and not one entry corresponds to a tool that the subagent can use. Starting it would be pointless, because it would have no way to act. From v2.1.208 on, Claude Code stops the launch and reports "Agent '<name>' would be spawned with zero tools — refusing". The text offers two ways forward: repair the `tools` frontmatter of that agent, or pass a different `subagent_type` so that another agent handles the work.